**Q: When I attach an uploaded file to a Claude Managed Agents session, does the session point at my upload or get its own version?**

It gets its own. Creating the session makes a session-scoped copy of the file, and the copy has a different `file_id`. In TypeScript:

```ts
const uploaded = await client.beta.files.upload({ file })
const session = await client.beta.sessions.create({
  /* ... */
  resources: [{ type: 'file', file_id: uploaded.id, mount_path: '/data.csv' }],
})
// session.resources[0].file_id !== uploaded.id
```

If your code looks up records by file ID, don't expect the mounted resource's ID to match the upload's. The two files also have different lifetimes: the copy is garbage-collected with the session, while the original stays until you delete it.